**Finance wants our spending narrowed down to Claude Meetings and Claude Science. Can I filter the reports that way from Ruby?**

Yes, given a recent enough Anthropic Ruby SDK. The usage and cost reports have a product filter, and the two products were added to it in separate releases. Version 2.21.0, released on 2026-12-14, added Claude Meetings. Version 2.23.0, released on 2026-12-18, added Claude Science. To have both in the filter, use 2.23.0 or later.

Version 2.21.0 also added chat and session tags to the usage and cost reports.